**Recipe: a "careful" switch for a Python study helper built on Claude**

A tutoring script answers flashcard questions most of the time and an occasional hard word problem. This recipe uses the Claude API Python SDK with adaptive thinking, where Claude picks the amount of reasoning for each request, and adds a flag for the hard cases.

```python
client = anthropic.Anthropic()

def tutor(prompt, careful=False):
    if careful:
        prompt += " Please think hard before responding."
    response = client.messages.create(
        model="claude-opus-5-6",
        max_tokens=16000,
        thinking={"type": "adaptive"},
        messages=[{"role": "user", "content": prompt}],
    )
    for block in response.content:
        if block.type == "text":
            print(block.text)
```

**With the flag off.** Claude judges how complex the question is and whether reasoning would make the answer better. The spread can be wide: one test at the default effort recorded 0–6 thinking tokens for naming a capital city, against 90–163 for a two-option pricing problem.

**With the flag on.** The appended sentence steers that turn, and any cached prompt stays as it is. The opposite nudge is `Answer directly without deliberating.` Claude Sonnet 5.6 can make mistakes in multistep calculations when asked for a direct answer, so that sentence carries a risk on that model.

**Why the loop filters by type.** A flashcard question can return with no thinking block, and the decision is repeated for every request. Selecting blocks whose type is `"text"` works whether or not thinking is present, while a fixed position in `response.content` would not.

**Variation.** If the helper becomes a cached multi-turn session and the right depth changes midway, for example when the student moves from vocabulary to proofs, use per-message effort. Effort is the level that governs how often and how deeply Claude thinks, and no level of it guarantees a thinking block.